# Design note: the Code tab of Claude Desktop under the HIPAA configuration

Local Claude Code sessions run in the terminal or in the Code tab of Claude Desktop. A Claude Enterprise organization that adopts the HIPAA configuration and has developers working in the Code tab should plan three Desktop-specific items. The configuration requires Claude Desktop v2.19675.0 or later.

**Sign-in restriction is set in two places.** The `forceLoginOrgUUID` key holds the organization ID. In Claude Code's managed settings, it makes Claude Code exit at startup when a claude.ai sign-in belongs to another organization. For the Code tab, set the same key in the Claude Desktop policy as well. With the key only in Claude Code's managed settings, a developer who already uses a Claude API key or a Claude Console account in Claude Desktop can go on running Code tab sessions with that credential.

**The tab may be switched off.** When the Primary Owner applies the HIPAA configuration, the Code tab can turn off for the whole organization. The rollout plan should include a step in which an Owner opens **Organization settings > Claude Code** (claude.ai/admin-settings/claude-code) and makes sure the **Desktop** toggle is on.

**Desktop has its own indicator.** After the configuration is applied, reload Claude Desktop or sign in again. The title bar should then carry a **HIPAA configured** label. Mac users open the sidebar to see it.

| Item | Where | What to do |
| :- | :- | :- |
| `forceLoginOrgUUID` | Claude Desktop policy | Set it in addition to Claude Code's managed settings |
| **Desktop** toggle | Organization settings > Claude Code | Have an Owner confirm it is on |
| **HIPAA configured** label | Claude Desktop title bar | Look after a reload or new sign-in |